**Q: I'm about to update Anthropic's mcp-server-dev plugin. Is there a list of the things in it that could have gone stale?**

Yes. The `build-mcp-server` skill has a reference file for this, at `plugins/mcp-server-dev/skills/build-mcp-server/references/versions.md` in the `anthropics/claude-plugins-official` GitHub repository. It gathers every version-sensitive claim in one place and tells maintainers: "When updating the skill, check these first."

Its table has six pins: the `@modelcontextprotocol/ext-apps@1.2.2` CDN pin, Claude Code ≥2.1.76 for elicitation, the MCP spec 2025-11-25 status of CIMD and DCR, MCPB manifest schema v0.4, Cloudflare's `agents` SDK with its `McpAgent` API, and a Cloudflare template path. Each row says where the claim is stated and when it was last verified. All six show 2026-03.